Every transcript in the eval set for a Claude-based board game rules helper repeats the same long rulebook text. Inspecting the data embedded in her hillclimb eval report, `report.html`, the developer finds short markers like `"\u0001S:<key>"` where the rulebook should be and fears that the text was lost.

The markers are references into `strtab`, a string table:

```ts
strtab?: { [key]: string }
```

Strings of 1 KB or more that repeat across transcripts are stored once in `strtab`, and each occurrence becomes a `"\u0001S:<key>"` reference. The script `hc-adapt.js` resolves the references at load, which restores the rulebook text.

This field exists only in the `report.html` embed. It never appears in `state.json`, the file handed from the adapter to the renderer, so she has no reason to write it or look for it there.